**Q: My self-paced `/loop` in Claude Code ran a few rounds, then an iteration finished with nothing scheduled. Can I make it go one more time in that situation?**

You can, through the environment variable `CLAUDE_CODE_LOOP_KEEPALIVE`. When it is `1`, Claude Code runs one extra iteration of an interactive self-paced `/loop` if an iteration ends with nothing scheduled.

Two conditions limit it. The loop has to be an interactive, self-paced one, and the iteration that ends with nothing scheduled has to be the second or a later one. What you get is a single additional iteration.

```bash
export CLAUDE_CODE_LOOP_KEEPALIVE=1
claude
```